Tobias, who maintains a warehouse inventory service, keeps a note open beside his terminal. It reads "keep it short, skip the recap," and he pastes it onto the end of nearly every message he sends to Claude Code.

An output style removes the need for that note. It is a set of instructions that changes how Claude responds and works with you for a whole Claude Code session, so the request doesn't have to be repeated in each prompt. The built-in styles cover common wishes: Concise makes responses shorter, Explanatory adds an explanation of each change, and Proactive has Claude start work without asking routine questions.

Since Tobias wants brevity, he runs `/config` in the terminal, selects **Output style**, and picks Concise. The style instructs Claude; it doesn't guarantee a behavior, so anything that must happen every time belongs in a hook.